Setting a real iPhone alarm from inside a conversation with Claude is the job of a marketplace plugin named Superclock. The alarms end up on the person's own iPhone, while the request for them is made in the chat. On the plugin's page in the Claude marketplace, an "Add to Claude" link sits above a list of what the Superclock plugin includes.